**Who buys usage bundles on a Claude Team plan, and how much can they buy?**

*We just moved our small company to Team. A friend on Pro told me discounted bundles top out at $2000 a month. Is that our ceiling too?*

Your friend's figure applies to individual Pro, Max, and Ultra plans. Claude Team has a higher cap: Owners and Primary Owners can purchase up to $3000 worth of discounted usage bundles per month. These bundles are usage credits paid for in advance at up to 30% off standard usage credit rates. As an illustration, three $1000 bundles add up to the $3000 monthly limit. If your team's usage goes beyond that limit, it is billed at standard rates.